**Q: We left Chat on but turned off the `coworkTabEnabled` switch a while ago. Now I can't find that switch, and members have tasks. Did something change?**

Yes. In the Enterprise Admin Console for Claude Desktop 3P, the **Unified Claude** switch replaces the earlier **Chat** and **Advanced file analysis** switches and the switch that set `coworkTabEnabled`, which the console no longer shows. Unified Claude combines chats and longer tasks into one experience. Until you save the new switch, your earlier settings decide what members get in current versions of Claude Desktop. If Chat or tasks were on, members get Unified Claude with tasks, even though you turned off the `coworkTabEnabled` switch. The new switch is under **Organization settings > Desktop 3P > Capabilities**, in **Allowed surfaces**.